**Sarcasm in tweet sentiment classification**

Sarcasm is a typical challenge in a prompt that asks Claude to categorize tweets as "Positive" or "Negative". It makes a tweet appear positive on the surface while the real sentiment is negative. Take the tweet "Yeah, sure, that was the best movie I've seen since 'Plan 9 from Outer Space'". The wording sounds like praise, but Plan 9 is famously terrible, so the correct label is "Negative". Adding examples to the prompt, each a sample tweet with its ideal label, shows Claude how to respond correctly to such tweets.